**Reach of the first credential added from Claude's connectors**

The **Claude's connectors** tab in Claude Tag turns on the first credential added for a service, such as Snowflake, in every workspace and channel as soon as it is saved. An admin who wants the Snowflake connector to have narrower reach should look at where a new connector applies before saving it with **Connect**.